Five statistics describe the spread of peer figures in an initiation report drafted with Anthropic's initiating-coverage skill: the maximum, the 75th percentile, the median, the 25th percentile and the minimum, labeled Max, 75th Percentile, Median, 25th Percentile and Min. The report then turns peer multiples into a value by applying them to the covered company's metrics, with the calculation shown under the heading "Implied Valuation". Those five rows make up the statistical summary of the comparable companies table in the skill's report template, part of the equity-research plugin in anthropics/financial-services.